Creating a new Word file takes the `docx` npm package, reading one uses `pandoc`, and checking the rendered result relies on LibreOffice (`soffice`) to make a PDF and Poppler's `pdftoppm` to turn the pages into JPEGs. The npm package is already installed, so `npm install docx` is run only when `require('docx')` fails. Together these four tools are the dependencies named by the docx skill in Anthropic's anthropics/skills repository.